**Embed the image if you want to know which one failed**

For a Claude request holding several images that must keep their size, base64 embedding gives the clearest diagnostics. The resize rejection then opens with the image's position in the request, and a Token counting call can reveal the problem before inference. Referencing images by URL or by file ID loses both: the check waits until the Messages API has fetched the bytes, and the error names no position. These rules apply to blocks that set `oversized_image` to `"error"` in `transformations`.